Whenever a literacy charity's treasurer needs total volunteer hours, he opens four spreadsheets and adds figures by hand. Training records live in yet another file.

Claude can consolidate this into one Excel workbook. The volunteer tracking system that Claude builds in Claude Academy's example has five interconnected tabs:

- Volunteer Directory: contact info and roles
- Hours Tracking: monthly logs with auto-calculations
- Training Tracker: certification status with conditional formatting
- Impact Dashboard: summary metrics and charts
- Reference Data: dropdown lists and lookup tables

Formulas produce totals automatically, visual indicators show status, and filtered views make reporting easy. To request a similar workbook, the treasurer would ask Claude for a tracking system with a volunteer database, hours tracking and reporting, a training completion tracker and impact metrics such as students served and hours contributed.